slack-mcp is an existing MCP (Model Context Protocol) server that lets Claude act in Slack. Once it is connected to Claude Code, Claude can do two things with it: post messages, or reply to specific threads. It plugs into the MCP client that Claude Code has built in, and MCP servers are set up with the `claude mcp add` command.